**How do I turn on extended thinking in the Claude Rust SDK and actually see a summary of it?**

Use the `.thinking()` setter on your `MessageCreateParams`. Extended thinking lets Claude reason before it answers. For the adaptive form with summarized output, pass a `ThinkingConfigAdaptive` whose display mode is `ThinkingDisplayMode::Summarized`. Both types come from `anthropic::types::messages`:

```rust
use anthropic::types::messages::{
    MessageCreateParams, MessageParam, ThinkingConfigAdaptive, ThinkingDisplayMode,
};

let params = MessageCreateParams::new("claude-opus-5-6", [MessageParam::user("Hello")], 16000)
    .thinking(ThinkingConfigAdaptive::new().display(ThinkingDisplayMode::Summarized));
let message = client.messages().create(params).await?;
```

Here `client` is an `anthropic::Client`, such as one from `Client::from_env()`. Check which thinking settings your chosen model accepts. The Rust SDK for the Claude API is in beta, so a minor release can change this interface.